After some back and forth, Omar and Claude have settled on a list of rules for cleaning up wordy notices at his imaging facility. He would like to call up those rules later with a few words instead of pasting the list each time.

The tool for this is a skill: written instructions that Claude opens when a job matches them. Staying in the same chat where the rules were agreed, Omar asks Claude to make the skill and names the phrase that should set it off:

```
Make a skill so that when I say "edit for clarity" it follows those rules.
```

"Those rules" points back to the list earlier in the conversation. There is one exception to plan for: if Claude can't save skills for him, Omar asks it for a step-by-step guide instead.